On Monday, a freelance developer had an agent analyze a client's login code. She has run several unrelated conversations in the same folder since then, and now she wants to go back to Monday's thread in particular.

The `resume` option of the Claude Agent SDK does this. Continuing would find only the most recent session in the directory, while `resume` accepts a specific session ID, captured earlier from the `session_id` field of the result message. The agent picks up with full context from wherever that session left off. In Python:

```python
async for message in query(
    prompt="Now implement the refactoring you suggested",
    options=ClaudeAgentOptions(
        resume=session_id,
        allowed_tools=["Read", "Edit", "Write", "Glob", "Grep"],
    ),
):
    if isinstance(message, ResultMessage) and message.subtype == "success":
        print(message.result)
```

The TypeScript form is `options: { resume: sessionId }`. A response that builds on Monday's analysis confirms the session resumed. Only the conversation is persisted, not the state of the files.